# The Claude connectors directory from a product builder's point of view

The Claude directory is Anthropic's listing of connectors, the integrations through which Claude accesses outside apps on a user's behalf. It launched in July 2025. By April 23, 2026, when Anthropic announced new connectors for everyday life, the company counted over 200 connectors in it, spanning popular design, finance, productivity and health apps.

Anthropic's announcement included an invitation to builders: anyone who makes a product that would be useful in Claude can submit it to the directory. The company's Help Center offers more information on getting started with connectors, together with security and privacy best practices for connecting data sources to Claude.

Two of Anthropic's statements bear on how a listed product reaches users in the Claude apps. The first concerns advertising. Anthropic said that Claude is ad-free and will remain so, and that there are no paid placements or sponsored answers in conversations with Claude.

The second concerns overlap between apps. A user may have connected more than one app that could help answer a question. Claude then shows all of them, and the user chooses. Anthropic described the ordering this way: "When two connectors could help, you see both, ranked by what's most useful to you." The stated basis for the ranking is usefulness to the user, and the final selection belongs to the user.